**Q: Options for keeping an eval at the end of `/claude-api build-eval`?**

There are three:

1. **Commit the eval.** This is the recommended choice. It covers the runner, the inputs, the grader and `.claude/hillclimb/<flow>/` without its `traces/` directory.
2. **Commit the eval and transcripts.** This is the same set plus `traces/`, which holds the transcripts of your Claude app's runs. It is only worth it if you want those transcripts in the repo as evidence.
3. **Don't commit.** This suits a one-off eval that you don't plan to rerun.

The two commit options are presented with actual file counts and sizes. After you pick one of them, the workflow stages the files, writes the `.gitignore` lines and makes the commit.